**Decision guide: does Workload Identity Federation fit your Claude workload?**

Workload Identity Federation (WIF) lets a workload exchange a JWT from your identity provider for a short-lived Anthropic access token. Four questions decide whether and how to set it up.

**Which endpoint does the workload call?** WIF setup applies to workloads that call the Claude API directly. A workload that reaches Claude through a cloud platform's own endpoint authenticates with that platform's credentials. Claude Models on Google Cloud (Anthropic managed), for instance, takes Google Cloud credentials. A workload hosted on Google Cloud that calls the Claude API directly can still federate, using Google Cloud as its identity provider.

**Are the prerequisites in place?** The person configuring federation needs the admin role in the Anthropic organization. The provider has to be OIDC-capable and supply its public keys as a JWKS, normally at a reachable endpoint. An air-gapped cluster can provide a pasted JWKS document. The workload itself has to be able to get an identity token from the provider.

**Which provider option applies?** The Claude Console's Connect workload wizard offers these choices:

| Your provider | Select |
|---|---|
| GitHub Actions, AWS, Google Cloud, Microsoft Entra ID, Kubernetes | That provider's tile |
| Another standards-compliant provider, such as Okta or SPIFFE | **Custom OIDC** |

A named tile saves typing, because it arrives with the issuer URL pattern and that provider's supported match fields already filled in.

**SDK or raw HTTP?** Where an Anthropic SDK supports your language, build the client with no API key and let the SDK perform the exchange, send the token on each request and renew it before expiry. The underlying token-exchange HTTP request is useful for debugging or for a language without SDK support.